Claude Code carries Deepgram's default engineering loop: start in plan mode, iterate until the plan is right, then let Claude execute and verify. It connects over the Model Context Protocol (MCP) to systems engineers already use, including Slack, Asana, GitHub and Grafana. The whole setup runs on a CLAUDE.md file and a few slash commands. Kris Efland, Deepgram's VP of Engineering, explained the choice: "A tight setup beats elaborate configs all day long."